**Q: When I call `prompts/get` on an MCP server, do I get back the finished answer, or something else?**

You get messages, not an answer. The Model Context Protocol (MCP) server returns a `messages` array, and the AI application adds those messages to the conversation for the model to follow. A response in protocol version 2026-07-28 has this shape, with the text shortened here:

```json
{
  "jsonrpc": "2.0",
  "id": 4,
  "result": {
    "resultType": "complete",
    "description": "Guide through vacation planning process",
    "messages": [
      {
        "role": "user",
        "content": {
          "type": "text",
          "text": "Plan a vacation from New York to Barcelona..."
        }
      }
    ],
    "_meta": {
      "io.modelcontextprotocol/serverInfo": {
        "name": "travel-server",
        "version": "1.0.0"
      }
    }
  }
}
```

Each message has a `role` and a `content` object. The `serverInfo` entry in `_meta` names the server that answered.